Tomasz owns a small print shop and has connected Zoho Books. At month end he is surprised that he still has to export two documents by hand, and he wonders whether something is broken.

Nothing is. The month-end-prep skill in Anthropic's Small Business plugin lists what Zoho Books supplies: invoices, expenses, purchase orders, customer payments, and bank and cash balances with an uncategorised count per account. It also lists three gaps: no bill object, no bank-transaction feed and no report endpoints.

Because of those gaps, the P&L (profit and loss) and the bank statement come into the close as exports. Tomasz exports those two from his systems, and the rest is read through the connection. The skill's mapping for this ledger is in the file `zoho-books-reconcile.md`.